The Dec 9, 2026 extension of the mobile access setting for Claude Team and Enterprise plans introduced no new setting. Anyone an organization had already blocked from the Claude mobile apps became covered for claude.ai in mobile browsers, for push notifications and for Claude Duet voice calls as well, and the organization needed to take no action.